**MCP Tasks extension (SEP-2663)**

The Tasks extension for the Model Context Protocol (MCP) lets certain requests be augmented with tasks. A task is a durable state machine that carries information about the execution state of the request it augments. Clients are meant to poll it and retrieve the result later, and the server generates a task ID that uniquely identifies each one. The extension is defined in SEP-2663, created 2026-04-27. That proposal has Final status and is preserved as a historical record of the accepted design, so the current MCP specification and its changelog are authoritative for requirements.